**The three CORS groups in Server Card hosting checks**

**CORS preflight**, **CORS on GET** and **CORS (this browser)** are the groups in which the MCP Inspector web client (since 2.21.0) tests cross-origin access to a Server Card, the JSON description of a remote MCP server. **CORS preflight** sends an `OPTIONS` request with an `Origin` and checks Status, `Allow-Origin`, `Allow-Methods` and `Allow-Headers`. **CORS on GET** sends a `GET` with an `Origin` and checks `Allow-Origin` and that `Expose-Headers` includes `ETag`. **CORS (this browser)** makes a real `fetch` from the Inspector page to see whether the card and its `ETag` are readable.